Basic Science is one of three evaluation frameworks in the Optimization Function Selection skill of Anthropic's bio-research plugin. Its two axes are how much was learned and how general or fundamental the object of study is, and the skill says a high score on either one yields substantial impact, without needing both. Four key questions go with it: How many systems or organisms does this apply to? Does it update understanding of a fundamental process? Will textbooks need to be rewritten? What new questions does this open?